Files that Claude generated in your personal chats can arrive in a Team or Enterprise workspace after a migration and then refuse to open. To avoid losing access, download them before you move, while the personal account still exists. This happens when the organization has code execution and file creation turned off.